**When the issuer in my Idira SWA token and the one I registered with Anthropic disagree, which side do I change?**

Change the Anthropic side, after one check. In Workload Identity Federation for the Claude API, this failure is reported as `jwt_issuer_mismatch`. The `iss` claim of the JWT-SVID, the short-lived token from Idira Secure Workload Access (SWA), is expected to equal the issuer URL that you registered.

Decode a JWT-SVID where the workload runs and read `iss`. Confirm that the value is your SWA trust domain's issuer URL. If it is, set the federation issuer's `issuer_url` to exactly that string, keeping a trailing slash if `iss` has one. The copy-it-over fix applies only under that condition, so don't register an `iss` value that isn't your trust domain's issuer URL.